A small business owner reviewing a series of outreach messages is expected to read the first one closely and skim the others. No message should queue until that owner has approved the sequence. These two points shape how Claude is told to lay out its draft: "Present the sequence for approval before anything queues." The instruction comes from the output template of the outreach-composer skill, one of the skills in Anthropic's Small Business plugin in the anthropics/knowledge-work-plugins repository on GitHub.